**"What worked, what didn't, and what we change" and "top three movers"**

Two phrases in the Claude Cowork ad performance recap prompt shape its output. "What worked, what didn't, and what we change" asks for next steps with the data behind them, so the analysis ends in a recommendation rather than a table. "Top three movers" acts as a length limit on the Slack digest, keeping the post short enough that the team actually reads it.